Replies and inbound leads produced by an outreach campaign go cold if nobody catches them, which is the job of `speed-to-lead`. Customers already lost are the target of `/reactivate`, and `growth-pulse` shows whether a pipeline push appears in the numbers. These are the follow-ups Claude proposes at the close of a run, never more than three and leaving out anything turned down earlier in the session, with `speed-to-lead` as the natural one. The run in question is grow-pipeline, from Anthropic's small-business plugin.